**After rotating my MCP tunnel's token through Helm, where do I revoke the API token that the chart used to do it? I can't find one.**

You can't find it because none exists. With programmatic access, the setup component of Anthropic's MCP tunnel Helm chart (research preview on Claude Platform) authenticates with Workload Identity Federation, so there is no API token to revoke.

The credential being rotated is the tunnel token, which the setup component fetches and stores in the `mcp-tunnel` Secret. Rotating it takes an incremented `tunnel.tokenVersion` in `values.yaml` and a `helm upgrade` with `--set setup.force=true`. This applies to programmatic access; an install without it rotates the tunnel token in the Claude Console instead.